**Q: Which jar carries the ProGuard config for the Anthropic Java SDK? I swapped `anthropic-java` for the core artifact and worry that I dropped it.**

You didn't drop it. The configuration file containing the keep rules is published with `anthropic-java-core`, the artifact that you now depend on directly. The base `anthropic-java` artifact depends on `anthropic-java-core` too, so either setup includes it.

Those keep rules are the reason the SDK remains usable with ProGuard and R8 even though it uses reflection. Both tools should find the published rules and apply them automatically. Should that not happen in your build, you can copy the keep rules manually.